The MCP Infrastructure Working Group builds automation for the Model Context Protocol project, and one of its initial deliverables concerns working group leads. The group plans to let authorized leads of MCP working groups invite contributors to the organization and manage access. The ability is limited to authorized leads and to their own groups. Deciding who holds a role remains a governance matter and is outside the Infrastructure Working Group's scope.